Kofi administers a repository for a logistics team and is setting the rules for its default branch. He would like to spare developers the chore of updating their branches before merging, and asks whether the review setup allows that.

For enforce mode of the pull request review crew, Anthropic's `pr-review-crew` quickstart, it does not. Branch protection or a ruleset on the default branch has to require the check `review-crew / people`, with GitHub Actions as its source, and has to turn on "Require branches to be up to date before merging".

The crew works out how many people must approve from GitHub's list of the pull request's changed files. A branch that is behind can merge changes that list does not show, such as edits to a file that an earlier merged commit moved.